The tres-invoice-bill-matching skill in the TRES Finance plugin for Claude Code requires at least one identifier from the user. A transaction hash is the best case, since it pins the match immediately. The alternative is an invoice or bill identifier, either the numeric internal ID or the human-facing `invoiceNumber`/`billNumber`. Both can be supplied together. If the user cannot say whether an identifier refers to an invoice or a bill, the skill accepts it and tries both lookups.